**`deletion_protection` on `anthropic_federation_rule`**

`deletion_protection` is an optional boolean argument of `anthropic_federation_rule`, the resource in the public beta Anthropic Terraform provider that binds an external OIDC identity to Anthropic. It controls whether Terraform refuses to destroy or replace the federation rule, either of which archives the rule. The default is `true`. To destroy or replace the rule, set the argument to `false` and apply that change first.

```terraform
deletion_protection = false
```